Two engineers at a cell-tower site leasing company disagree. One wants to pick the cheapest Claude model for agreement summaries and upgrade only if people complain. The other wants to start with the recommended model and cut costs later if necessary.

Anthropic's guidance for legal summarization sides with the second engineer. Legal summaries have to be accurate, so the starting model is Claude Opus 5.6, whose API name is `claude-opus-5-6`. A smaller model such as Claude Haiku 5.5 (`claude-haiku-5-5`) is the one to try when the documents are so large or so numerous that cost becomes a concern.

In Anthropic's Python example, the model is a parameter of the summarizing function that defaults to Claude Opus 5.6, so a trial is a small change:

```python
summary = summarize_document(document_text, details_to_extract)
trial = summarize_document(
    document_text, details_to_extract, model="claude-haiku-5-5"
)
```